One batch ID per line on standard output is a handy thing to produce before choosing which Claude Message Batch to poll or cancel. A Message Batch is a collection of Messages API requests that Claude's API works through asynchronously. The Go code below obtains an iterator, advances it until it stops, and finally exits if the iterator recorded an error. The method that supplies the iterator in the Claude Go SDK is `client.Messages.Batches.ListAutoPaging`.

```go
iter := client.Messages.Batches.ListAutoPaging(ctx, anthropic.MessageBatchListParams{Limit: anthropic.Int(20)})
for iter.Next() { fmt.Println(iter.Current().ID) }
if err := iter.Err(); err != nil { log.Fatal(err) }
```